**How to clear a stale sideloaded Claude for Office manifest**

Sideloading means pointing Office at a local manifest file instead of deploying it through M365 Admin Center. macOS keeps a sideloaded manifest as a file named `<addin-id>.manifest-*.xml` in each app's `Documents/wef` folder. Windows keeps a registry value under `HKCU:\SOFTWARE\Microsoft\Office\16.0\Wef\Developer`, so there is no per-add-in file to delete.

Anthropic's claude-for-msft-365-install plugin ships one helper per platform: `scripts/clear-addin-cache.sh` and `scripts/clear-addin-cache.ps1`. Each removes the entry for a single add-in `<Id>` through direct `rm` or registry edits and leaves other add-ins alone. Neither calls `office-addin-dev-settings`; the plugin's debug command says that tool's removal path "has burned us on customer calls".

1. Quit Excel, Word and PowerPoint.
2. Run the script with no arguments to list every registered add-in and confirm the ID.
3. Do a dry run by ID, which is the preferred input. A manifest path also works and simply reads the `<Id>`.
4. Add `--apply` or `-Apply`. Without it, nothing is removed.

```bash
./scripts/clear-addin-cache.sh
./scripts/clear-addin-cache.sh --id <GUID>
./scripts/clear-addin-cache.sh --id <GUID> --apply
```

```powershell
.\scripts\clear-addin-cache.ps1
.\scripts\clear-addin-cache.ps1 -Id <GUID>
.\scripts\clear-addin-cache.ps1 -Id <GUID> -Apply
```

5. Read the result. "NOT cleared" with a non-zero exit means the ID matched nothing, because of a typo or an add-in already removed. Copy the ID from the no-argument list and retry; a miss does not justify a folder-wide wipe.
6. Reopen the app. The removal takes effect only when Office re-reads on launch, and a backgrounded app still counts as running. Confirm no process lingers with `pkill -f "Microsoft Excel"` on macOS or Task Manager on Windows.

Config that is still stale after the restart means the service-side cache has not caught up. Wait, or use a fresh `<Id>`.